An engineer at a scheduling-software company wants customers to reach her product from inside their AI assistant, whether they work in a browser or a desktop app. Claude's Integrations, which Anthropic announced on May 1, 2025, address this. They let Claude work with remote servers built on the Model Context Protocol (MCP), an open standard connecting AI apps to tools and data, across the web and desktop apps.

The work divides between two groups. Developers like her build and host MCP servers that enhance Claude's capabilities. Users discover those servers and connect them to Claude, and they can connect any number of them. A customer could therefore connect her server alongside others. Before Integrations, MCP support was limited to Claude Desktop through local servers.